**Q: Our code has an old Claude model ID hardcoded. Can the `claude-api` skill tell me what's current, or does it only cover SDK syntax?**

It goes well beyond syntax. The `claude-api` skill, an open-source Agent Skill that ships with Claude Code, handles model versions in two ways.

First, it carries current model information: model IDs, context window sizes, and pricing. That is the material for finding what is available now.

Second, it guides the upgrade itself. Type:

```text
/claude-api migrate
```

This subcommand gives step-by-step guidance for moving Messages API code to a newer Claude model. The guidance includes breaking changes and behavior shifts, so it covers more than swapping one ID for another.